Trail tips on a hiker's smartwatch fit in a few lines. The app behind them asks `claude-sonnet-5-6` first and lets a backup model take refused questions. Its developer currently chops long backup replies in her own code, after the model has already written them and the attempt has been billed.

The limit can go into the request. Server-side fallback, which retries a refused request on another model, accepts settings on each entry in the `fallbacks` field. Setting `max_tokens` or `output_config.effort` on an entry limits what that fallback model writes, which caps the attempt.

This controls spend because an attempt that answers is billed at the prices of the model that ran it. She can check the effect in the `output_tokens` of the fallback entry in `usage.iterations`. The feature is in beta on the Claude API and Claude Models on Google Cloud (Anthropic managed), header `server-side-fallback-2026-07-01`.